Keeping earlier chats visible in Claude Desktop during a bootstrap server outage depends on one identifier in the fallback profile, where `bootstrapEnabled` is `false`. The profile should mirror what the configuration server does: the same value when the server supplies one, and no key at all when it doesn't. Organizations whose `bootstrapUrl` targets the Enterprise Admin Console take the UUID contained in that address. The key that holds it is `deploymentOrganizationUuid`.